To find out which specific error stopped a plugin marketplace archive check, a client reads the body of the error response. When Validate Plugin Marketplace Archive (`POST /v1/organizations/plugin_marketplaces/validate_archive`) returns `unsupported_charset` or `sandbox_egress_restricted`, the code sits inside `error`, under `details`, so its full path is `error.details.error_code`. General HTTP errors remain possible as well. Only Claude Enterprise organizations without HIPAA readiness enabled can call this Plugins API endpoint; Claude Platform (Claude Console) organizations have no access.